**We have zero data retention for Claude Code, so I figured any Claude Design projects we move to Claude fall under it too. Correct?**

That's mistaken: zero data retention (ZDR) doesn't cover artifacts, and a moved project becomes an artifact. It's kept until deleted, unless your organization has a retention period that covers artifacts.

Moving also takes a step first. In organizations with ZDR for Claude Code, artifacts are off until an owner turns them on, and projects can move from standalone Claude Design only after that. Should you leave artifacts off, people can download their projects before the standalone version closes on December 14, 2026.